The self-hosted Agent Proxy (public beta) runs in your own network, between the Claude Code sessions of a self-hosted environment and the services they call, but hosting it yourself doesn't keep all request data inside that network. Some data from your sessions' requests reaches Anthropic. One part of it is the check: a message describing a request, which the proxy sends so that Anthropic can answer what the proxy should do with it.